An engineer exports the messages of an enormous Claude Code session and finds that the export stops while the work is clearly unfinished. He retries several times, suspecting a paging bug in his script.

He should check `truncated` on the session object from the Claude Compliance API's `GET /v1/compliance/apps/sessions/local/{local_session_id}`. This boolean defaults to false and is true when a local session has more inference calls than the service can return for one session, which is 100,000. The messages endpoint then returns only the earliest calls, up to that number, and ends before the session does.

Truncation also affects timing. `updated_at` becomes a lower bound on the latest call, and the list and retrieve endpoints may report different values for it. His export should mark such sessions as incomplete. Any session within the 100,000-call bound has `truncated` false.